**What `data_refreshed_at` tells you**

`data_refreshed_at` marks how far the figures in a Usage and Cost Analytics API response reach. This beta Claude Platform API returns the timestamp with every response from both `GET /v1/organizations/analytics/usage` and `GET /v1/organizations/analytics/cost`. Usage that occurred after that moment is missing or only partly counted. The timestamp doesn't promise completeness before it either, since earlier usage might also be missing or partial. When no data is available for any part of the requested range, the field is `null` and `data` comes back empty.